Panic set in at an online florist when a developer noticed, after a major upgrade, that the tunnel's identifier had been deleted from the configuration and not re-added anywhere. Would Claude's link to the delivery-slot server be replaced by a brand-new one?

It would not. When the Anthropic Helm chart for MCP tunnels on Claude Platform (research preview) is upgraded from 1.x, the ID's location changes from `api.wif.tunnelId` to `tunnel.id` as of chart 2.0.0, and leaving `tunnel.id` unset is safe. The setup component, which provisions credentials under programmatic access, reuses the tunnel ID already stored in the `mcp-tunnel` Secret whenever it re-runs.

Adding the `tnl_...` value under `tunnel.id` is still worthwhile, as it keeps `values.yaml` accurate. The upgrade also calls for changing the federation rule's scope in the Claude Console from `org:manage_tunnels` to `workspace:manage_tunnels`.